`claude-mythos-5-1` and `claude-mythos-5-2` appear on a support list together with three Fable IDs (`claude-fable-5-2`, `claude-fable-5-1`, `claude-fable-5`), three Opus IDs (`claude-opus-5-6`, `claude-opus-5-5`, `claude-opus-5`) and two Sonnet IDs (`claude-sonnet-5-6`, `claude-sonnet-5-5`). What these ten have in common is a Claude Platform beta for retrying a refused request on another model without paying to cache the conversation a second time. That beta is fallback credit.